**Q: Am I right that something can count as an adverse event even if nobody thinks the study drug caused it? I'm using the NIH/FDA template from Anthropic's clinical-trial-protocol skill.**

Yes. The example definition in Section 8.3.1 of that template, found in the anthropics/healthcare repository, cites 21 CFR 312.32(a) and describes an adverse event (AE) as "any untoward medical occurrence associated with the use of an intervention in humans, whether or not considered intervention-related". The final clause settles your question: an occurrence need not be judged related to the intervention to meet the definition. The template offers this wording as example text, provided as a guide to customize as needed.